**`systemPrompt` as a tool search hint in the TypeScript Claude Agent SDK**

The `systemPrompt` option sits inside the `options` object passed to `query()` in the TypeScript Claude Agent SDK. To hint at tool categories for tool search, which loads tool definitions only when the agent searches for them, give it three fields. Set `type` to `"preset"`, set `preset` to `"claude_code"`, and put your sentence in `append`, which adds it to the preset's prompt.

```typescript
options: {
  systemPrompt: {
    type: "preset",
    preset: "claude_code",
    append: "You can search for tools to interact with Slack, GitHub, and Jira."
  }
}
```